**Q: We built an internal plugin and it lives in GitLab. Do I have to move it to GitHub before our staff can get it in Cowork?**

No move is needed. An Owner of a Claude Team or Enterprise organization can add the organization's own plugins for claude.ai and Cowork in three ways: from a GitHub repository, from a GitLab repository, or from a zip file. Your GitLab repository qualifies. Go to **Organization settings > Plugins & skills** and open the **Inventory** tab (called the **Plugins** page in the layout with a **Library** group), which is where you add your own plugins. The same place lets you set the plugin's availability: hidden, available for members to install, installed for everyone, or required.